**Working before the unified experience arrives**

An account that doesn't yet have chat and Claude Cowork combined in one conversation, the arrangement called the unified Claude experience, continues to use each one separately. This separate arrangement goes by the name Cowork (Legacy). The guide "Get started with Cowork (Legacy)" covers starting a Cowork session, and "Manage Cowork on Team and Enterprise plans (Legacy)" serves people who manage an organization.